**Q: My app parses a JWT from its credentials file at startup, so a plain placeholder breaks it inside the Claude Code sandbox. Any fix?**

Add `"decode": "jwt"` to the file's `mask` entry in `sandbox.credentials.files`. Claude Code then looks for JSON Web Tokens in the file, using a built-in pattern or your `extract` regex, and swaps each verified token for a fake one that is structurally valid, so your code can still decode it.

Combining the fields changes what `extract` does: each capture is tested as a possible JWT instead of being replaced outright. If no candidate verifies, `onExtractNoMatch` decides the result, and its default `"warn"` leaves the real file readable. On macOS with filesystem isolation on, the entry acts as `deny` before `decode` runs.